**Comparison: what a Claude Tag Bundle reports and what it holds**

Get Bundle Repositories, part of the beta Claude Tag API for Claude Enterprise organizations, answers with a Bundle's write access list and read-only list in a single unpaginated response. Both lists are sorted by Unicode code point, ignoring case, and they use GitHub's names at request time. An entry therefore changes after a repository or organization rename even though nobody edited the Bundle.

The response is not a full inventory of the Bundle's GitHub access.

| The Bundle holds | The read shows |
| --- | --- |
| Write and read-only access to one repository, which a person can grant in claude.ai | The repository in the write access list only |
| Access to a personal account's repositories | Nothing, although it can be write access |
| Access through a GitHub Enterprise host that uses a port other than 443 or is set up twice | Nothing, although it can be write access |
| Access to a GitHub organization that was disconnected | Nothing, but it can work and be listed again if the connection returns |
| Access to a repository that the GitHub App stopped reaching | Nothing, but it can work and be listed again if the repository returns |

The first row can be resolved through the API. Removing the repository from the write access list alone moves it into view in the read-only list, while sending both lists without it to Update Bundle Repositories ends both kinds of access.

The other four rows survive even a request that clears both lists, and claude.ai is the place to change them. One exception exists: adding `owner/*`, the entry for every repository that the GitHub App reaches in an organization, drops access to the repositories that the App stopped reaching there.